SEP-1686, the Model Context Protocol (MCP) tasks proposal created on 2025-10-20, supports concurrent and pollable tool calls for operations that execute in the range of a few minutes. Its reach is narrower for analyses on the order of hours. For those, the stated ideal was some form of push notification system that avoids blocking agents, and SEP-1686 offered only a framework that could extend to support it.